Organizations setting their 2026 priorities had four areas to attend to immediately, in Anthropic's view. They should embed security architecture from the earliest stages, extend agentic coding (work done with code-writing AI agents) beyond engineering teams, use AI-automated review to scale human-agent oversight, and master multi-agent coordination. This list came from Anthropic's January 21, 2026 article introducing the 2026 Agentic Coding Trends Report, "Eight trends defining how software gets built in 2026."